**Keeping hand-written field lists in step with the spec**

Listing the fields of a generated type by hand is risky when leaving one out would cause a bug, because the spec can change the type while the list stays as it was. The CLAUDE.md of anthropic-sdk-typescript names doing this unguarded as a common mistake. The guard it expects fails to compile in that situation and is checked by `tsc` via `./scripts/lint` rather than by the test runner. The document calls this guard a tripwire.